Writing a follow-up email after a phone call requires knowing which call it was, who the other party was and where to reach them by email. For a recent RingEX phone call, the RingCentral plugin for Claude has a skill that takes the call from the user's RingEX call history, works out the other person and their email address, and drafts the message, which can optionally be sent. That skill is `call-followup-email`.